A consultant has already got a client's tunnel under Terraform management and is now adding the certificate authority's certificate to it. Before editing the pipeline, she wants to know whether the certificate step calls for a different credential or a different kind of organization than the tunnel step did.

It does not. For the `anthropic_beta_tunnel_certificate` resource of the Anthropic Terraform provider, the API accepts the same credentials and organizations as for the `anthropic_beta_tunnel` resource. A credential and organization accepted for the tunnel are accepted for the CA certificate attached to it, so both resources can sit in one configuration, with the certificate referring to the tunnel:

```terraform
resource "anthropic_beta_tunnel_certificate" "example_beta_tunnel_certificate" {
  tunnel_id          = anthropic_beta_tunnel.example_beta_tunnel.id
  ca_certificate_pem = var.tunnel_ca_pem
}
```